# Moving memory between Claude and other AI providers

Claude's memory can travel in two directions. An import brings memories from another AI provider into Claude. An export takes your Claude memory out, either as a backup or to migrate it to a different service.

Importing is offered on the Free, Pro, Max, Ultra, Team, and Enterprise plans, and it works on the web and in Claude Desktop. Claude has a built-in import flow for the job, and the process has three stages. First, you give your current AI service a prompt that makes it list what it knows about you. Second, you open the import flow in Claude. Third, you paste the text that the other service produced and import it. Memory imports are experimental and still in active development, so Claude may not always succeed in incorporating what you import.

Two versions of Claude's memory from chats exist at the same time. The improved version, called the new memory experience, is available on every plan: Free, Pro, Max, Ultra, Team, and Enterprise. The earlier version, called the legacy memory experience, is still in use at a small number of Team and Enterprise organizations. The two versions have separate instructions, so a member of a Team or Enterprise organization should find out which one applies before following any steps in Settings.